A land surveyor's truck is broken into and her work laptop is gone. The firm's developer opens his emergency script, whose first line signs her out of Claude. That line is in the wrong place.

For a Claude Enterprise organization, the steps run in this order:

1. Sign the person out of the identity provider, or disable the account there.
2. Look up the member by email with the Admin API and check that the result is the right person.
3. Call `POST /v1/organizations/users/{user_id}/sign_out` (in beta), which signs the member out everywhere without removing them.
4. Check the audit log export or Activity Feed for a sign-in after the request.
5. Confirm the sign-out where it is recorded, and review what the request doesn't end.

The identity provider leads because the thief could otherwise sign in to Claude again through the laptop's identity provider session or her mailbox.